Settings > Usage is where usage credits are turned off, which is one of two ways to stop a Claude-made Home Screen widget on iPhone or iPad from spending them. The other way is to delete the widget and then check Scheduled for its task. Claude-made widgets are a beta feature of the Claude app on the Pro, Max, and Ultra plans, and they use credits only past the plan's usage limit and only when credits are on.